**Metadata on MCP notifications**

Any notification in the Model Context Protocol (MCP) 2026-07-28 can carry metadata in a `_meta` field of its params, and that field may be left out. When present, its keys obey every naming rule of `MetaObject`, the base type for `_meta` contents. One key is defined specifically for notifications, and the type marks it optional: `"io.modelcontextprotocol/subscriptionId"`, whose value is a `RequestId`. The schema names this extended metadata type `NotificationMetaObject` and names the params interface that holds it `NotificationParams`.